Giving agents specialized knowledge and workflows is the purpose of an open standard that Anthropic handed to a foundation under the Linux Foundation. The recipient was the Agentic AI Foundation, and Anthropic announced the donation on Oct 22, 2026. The standard in question is Agent Skills, in which each skill teaches an agent a task.